**Pre-release checklist: what a `pause_turn` continuation must carry on the Claude API**

Before shipping an application that uses server tools, the tools Anthropic runs such as web search, confirm that its continuation requests are complete. A continuation is the request you send after a Claude API response stops with `pause_turn`. Each item below names what to check and what goes wrong without it.

1. **The tool definitions match the original request.** A paused turn can end on a `server_tool_use` block, the record of a server tool call, before that tool has run. If the continuation no longer includes the tool, the API returns a validation error. Check any code path that trims or rebuilds `tools` between requests.

2. **All paused responses are in `messages`, oldest first.** A continuation response holds only new content and does not restate earlier work. After two pauses, the history needs both paused responses. A request missing an earlier one loses that work and can return a 400 error.

3. **The container ID travels forward.** Some responses include a `container`, as those using the code execution tool do. Send its ID back. Otherwise the continuation runs in a new container, and files created earlier in the turn are gone.

4. **The resumption token is present when Resumable Messages are enabled.** Resumable Messages are in beta. When a request turns them on, the `pause_turn` response is continued with its resumption token. A continuation that enables the feature but omits the token can return a 400 error.

Items 1 and 2 apply to every paused turn. Item 3 depends on whether the response has a `container`, and item 4 on whether the request enables the beta.